**Doesn't Anthropic Sandbox Runtime just use bubblewrap on every operating system?**

No, bubblewrap is the Linux mechanism only. Anthropic Sandbox Runtime (`srt`) uses a different tool on each of its three platforms:

- **macOS:** `sandbox-exec` with custom profiles, with no additional dependencies.
- **Linux:** `bubblewrap` (`bwrap`) for containerization.
- **Windows:** a bundled helper named `srt-win.exe`, with no additional dependencies.

Windows support is labelled alpha. The `srt-win.exe` helper ships inside the npm package for x64 and arm64, and it requires a one-time elevated `windows-install` step. Linux is the platform where you install packages yourself: `bubblewrap`, `socat` and `ripgrep`.